A team that needs comprehensive investment materials, professionally formatted and containing insights driven by data, can produce them with Anthropic's solution for financial professionals. This is the investment memo creation use case of Claude for Financial Services. Even though the output is an investment memo, the product's purpose remains research and analysis, and it is not built to provide investment advice.